**I assumed that revoking a CA on a Claude Enterprise MCP tunnel leaves a grace period while running installs catch up. Is that right?**

No. Once a certificate authority (CA) is revoked, requests fail immediately on every install of the tunnel stack that still uses it. The failures continue until one of two things happens: an Owner adds that CA again, or you replace the CA. To avoid the outage, print each install's CA fingerprint before asking an Owner or Primary Owner to revoke anything, and compare the 64 hexadecimal characters with the entries under **Certificates** on the tunnel's page. A CA that matches a running install is one whose revocation would break that install's requests.